**Q: We export Claude Code usage metrics and want to break them down by team. Any way to attach our own dimensions?**

Use the `OTEL_RESOURCE_ATTRIBUTES` environment variable. Since Claude Code 2.1.161, the values set in `OTEL_RESOURCE_ATTRIBUTES` are included as labels on metric datapoints. Because the labels are on the datapoints themselves, you can slice usage metrics by custom dimensions of your choosing. Team is one such dimension and repo is another, so a per-team or per-repository breakdown comes from putting those values in that variable. Version 2.1.161 is the release that introduced this labeling.